**The thread name `anthropic.advisor`**

`anthropic.advisor` is the thread name that identifies an advisor consultation in Claude Managed Agents. It appears on a `session.thread_created` event, and that combination tells a client that the consultation has started. The event type alone is not enough evidence, because `session.thread_created` also announces a subagent thread spawned in a multiagent session. Nor does `workflow_run_id` separate the two: it is `null` on advisor threads and on spawned subagent threads alike, and holds a run's id only when a workflow run created the thread.